**"Approve automatically (JIT)" and "Sync with SCIM": re-enabling provisioning**

"Approve automatically (JIT)" and "Sync with SCIM" are the two provisioning modes to choose between in the final step of switching a Claude or Claude Console organization's identity provider (IdP). After the new IdP is set up for single sign-on and provisioning, the administrator selects one of them to switch the provisioning mode and clicks "Save Changes" to apply it. This re-enabling step is done only if applicable.